**`SendJsonCommand` in the Zoom plugin's Windows Video SDK example**

`SendJsonCommand(handler, type, data)` is the sending function of the JSON command pattern in the partner-built Zoom plugin's Windows Video SDK command channel example. It fills `root["type"]` and `root["data"]` on a `Json::Value`, serializes that object with a `Json::StreamWriterBuilder` and `Json::writeString(builder, root)`, copies the text into a `std::wstring`, and broadcasts it through `SendToAll` on the example's `CommandHandler` wrapper class.

```cpp
void SendJsonCommand(CommandHandler* handler, const std::string& type, 
                     const Json::Value& data) {
    Json::Value root;
    root["type"] = type;
    root["data"] = data;
    
    Json::StreamWriterBuilder builder;
    std::string jsonStr = Json::writeString(builder, root);
    std::wstring wideStr(jsonStr.begin(), jsonStr.end());
    
    handler->SendToAll(wideStr);
}
```